Matt Pocock's Skills, a plugin of 21 agent skills in the Claude marketplace, counts non-functional code and architectural decay among the failure modes of working with AI agents. Its listing answers non-functional code with test-driven development (TDD) and structured debugging loops. Against architectural decay, the listing names three measures: specs, architecture review and codebase design skills.